**Q: I assume the Fable limit reset in Claude wipes my whole weekly usage, same as a weekly reset?**

No, it's narrower on the weekly side. A Fable limit reset gives back only the weekly usage you spent on Fable models. Weekly usage that went to other models stays exactly where it was. The five-hour limit is handled differently: if your account has one, the Fable limit reset refills it completely, and that refill covers usage spent on other models as well as on Fable. For example, if your week was split between Fable and another model, only the Fable share of your weekly usage returns. Like the other Claude limit resets, it's given occasionally to eligible plans and can't be undone once used.